**Bootstrap server or admin console and the macOS update prompt**

A bootstrap server and the admin console each supply configuration that Claude Desktop downloads in a third-party (3P) deployment. On Macs that use either one, macOS can ask a standard user for an administrator's name and password before an update installs, until the app has downloaded the server's or console's configuration once for that user. For example, macOS can ask before the user's first sign-in. This is an exception to the prompt-free updates that the `.pkg` of Claude Desktop 7.37095.0 or later gives standard accounts.